**Q: We bring our own CA, the Helm release is healthy, and a fix told me to run MCP tunnel setup again (Claude Enterprise). How do I make it run?**

A: Leave the release installed and apply the change. Because you use your own certificate authority (CA), add a flag after `-f values.yaml` in the command so that setup runs:

```bash
-f values.yaml --set setup.force=true
```

That is the path for any case other than a failed first install or a failed upgrade. A failed upgrade is handled differently: leave the release installed and run the same `helm upgrade` again.

Either way, keep the `mcp-tunnel` Secret, since it can hold a CA already on the tunnel. Setup doesn't run if your certificate option is your own server certificate.